**Does any failed turn wipe out my goal in Claude Code? I got a warning about an "unrecoverable error" and the goal was gone.**

Only one class of failure does that. Claude Code clears the active `/goal`, the completion condition Claude was working toward, when a turn fails on an error that won't go away until you fix it. An exhausted credit balance is one example.

The warning names the cause. It begins with `Goal cleared after an unrecoverable error` and finishes with `Run /goal again to continue`. Deal with the cause first, then set the goal once more using `/goal <condition>`.

After any other error, such as an overloaded server or an API rate limit, the goal remains set.